**Comparing token counts on both sides of the gateway**

To learn whether an LLM gateway alters token counts on their way to third-party (3P) Claude Desktop, put two records of one request side by side. The first is what the provider sent, as captured in the gateway's upstream response log. The second is what arrived at the client. Any difference shows that the gateway is changing data it should pass along untouched. The part of the response to compare is the `usage` object.